**Approving messages Claude Code sends to another machine**

*I've got Claude Code sessions on a laptop and a desktop, and I usually run in `bypassPermissions` mode. I'd love to be asked before Claude messages a session on the other computer, but I guess bypass mode rules out any prompt?*

It doesn't rule out this one. Turn on `isolatePeerMachines`:

```json
{
  "isolatePeerMachines": true
}
```

Claude Code will then need your explicit approval before Claude's `SendMessage` reaches any of your sessions beyond the current machine, and the prompt shows up in `bypassPermissions` mode too. You have to opt in, because the Boolean is unset by default and cross-machine messages skip this approval until it is `true`. The approval needs Claude Code v2.1.224 or later.